A team can give Claude Code a shared bit of personality by committing `settings.json` to source control, so that everyone gets the same custom spinner verbs. Setting them up takes only a request to Claude. You choose whether your own verbs extend the default list or take its place entirely.